**Q: Want to test two content approaches on Bluesky. Anything in the Automations.app plugin for that?**

Look at `bluesky-editorial-experiment`, a skill in the Bluesky Posts Skills plugin by Automations.app. It designs a Bluesky content experiment that is small and human-reviewed. The design includes three elements: a defensible comparison, decision rules and integrity checks. Designing the experiment is the skill's task. Since the plugin is instruction-only and has no live Bluesky integration or posting, it does not publish the test content for you.